`client.beta.sessions.update` in the Python and TypeScript SDKs (`client.Beta.Sessions.Update` in Go) maps to UpdateSession, `POST /v1/sessions/{session_id}`, in the Claude Managed Agents beta. It accepts changes to `metadata` and `title`; to `agent.tools` and `agent.mcp_servers`, provided that the session is `idle`; and to `budget`, the session's cost cap, provided that the session already has one. It does not accept `vault_ids`. That field is create-only, so an update containing it is rejected, and the vaults have to be named when the session is created.